`modelPricing`, the Claude Code managed setting for reporting costs at contracted rates (v2.1.242 or later), has two limits. First, the cost figures Claude Code reports with it in effect are still estimates. Second, it does not reach the `/model` picker, where the per-million-token prices continue to appear at list price even though `/usage`, the status line, and OpenTelemetry use the organization's configured rates.